Condition 2 of the SIL Open Font License 1.1 lets Original or Modified Versions of the Font Software (the licensed font files, as distributed or as derivatives) be bundled, redistributed and/or sold with any software. Each copy must contain the copyright notice and the license. These may take the form of stand-alone text files, human-readable headers, or appropriate machine-readable metadata fields within text or binary files, as long as the user can easily view those fields. Anthropic's anthropics/skills repository reproduces the license in THIRD_PARTY_NOTICES.md.